Update (`POST /v1/agents/{id}`) and create (`POST /v1/agents`) answer different needs in Claude Managed Agents. Update is for what is conceptually the same agent with tweaked behavior, such as a better prompt or an extra tool, and a real change becomes a new version of that agent. Create is for a different persona or purpose. When the case is unclear, apply the rule of thumb: an agent that would be given the same `name` should be updated.